Tomás, a data analyst, worries that clicking an "install" link in a forum post could run something harmful on his laptop without any sign on screen. For Model Context Protocol (MCP) clients that offer one-click setup of local MCP servers, SEP-1024 (a Final proposal created 2025-07-22) targets that fear. The client must get his consent before executing the installation command, which SEP-1024 says counters arbitrary code execution by keeping malicious commands from running silently. He sees the exact command and a danger warning, and nothing proceeds unless he approves. The protection has a limit that SEP-1024 calls user override: Tomás can still approve a malicious command despite the warning. He should read the command and cancel if he distrusts it. SEP-1024 is a historical record, and the current MCP specification holds the authoritative rules.